At its `high` effort setting, pre-release Claude Fable 5.2 fell between two cheaper models in Anthropic's November 3, 2026, DeepResearch Bench II results, a rubric-graded test of research agents. It was 0.5 points ahead of Claude Sonnet 5.5 at `high`, but the 95% interval ran from -1.2 to 2.2, and it cost about 4.3 times as much per task. It was 1.9 points behind Claude Opus 5.5 at `medium` (interval -3.6 to -0.2) while costing about 2.9 times as much. The comparison covers the 44 tasks every setting answered and the judge fully graded.